A logistics startup sells a route-planning helper in which Claude crunches delivery numbers by running scripts. One customer buys through AWS, another through Google Cloud and a third through Microsoft. The lead developer wonders whether she must build her own script runner for some of them.

Claude's code execution tool, which runs Bash commands and file operations in a sandboxed container, is stable on four platforms:

- Claude API
- Claude Platform on AWS
- Claude Models on Google Cloud (Anthropic managed)
- Microsoft Foundry (hosted on Anthropic)

If her three customers use these offerings, the tool is available to each of them. One model has a shorter list. For Claude Mythos Preview, code execution is supported on the Claude API and Microsoft Foundry, so a deployment of that model should go to one of those two.